A developer who wants guided help building a feature, with attention to understanding the codebase and to architecture, can describe the feature after the command name or leave the description out:

```bash
/feature-dev Add user authentication with OAuth
```

The text after the name reaches the prompt as the initial request by way of the `$ARGUMENTS` placeholder. This is the `/feature-dev` command from the Feature Development Plugin in anthropics/claude-plugins-official on GitHub. Its file, `plugins/feature-dev/commands/feature-dev.md`, gives the description "Guided feature development with codebase understanding and architecture focus."